# Design note: a nightly dependency audit

**Goal.** Flag only the packages added or changed since the previous night's pass. The audit builds on `scheduled_review.py`, the Python Claude Agent SDK script in the Claude Cookbook's scheduled repository reviewer.

**Session strategy: resume.** The comparison runs against the whole package inventory that the reviewer read last time. Little of that inventory reaches the structured reply, so feeding last night's findings into a fresh session would leave most of it behind. Carrying it ourselves would require serializing everything the reviewer observed. Resuming through `ClaudeAgentOptions(resume=...)` spares us that work.

**Prompt.** The follow-up prompt, used on every run after the baseline, names what the review tracks. Ours points at new dependencies. The same prompt could be aimed at breaking API changes or TODO debt for a different job.

**Known cost of resuming.** The session gathers context as it lives on. That growth increases spend and can hold the reviewer to old conclusions. We will delete `.last_review_session`, the file beside the script, once a week and whenever the repository changes shape. The run after each deletion reviews cold and builds a new baseline.

**Health signal.** Follow-up runs log a `recalled_findings` count. A falling count means the session has degraded, and we reset it then even if the weekly date has not arrived.

**Budget.** The budget is a backstop against runaway runs. Baselines, including each rebuild after a reset, run under `FIRST_RUN_BUDGET_USD`. Follow-ups run under `FOLLOW_UP_BUDGET_USD`, which the nightly schedule multiplies. With the defaults, the worst month is roughly 30 × $0.50 = $15 plus the cold rebuilds, while the recipe's recorded runs cost a few cents apiece.